PanOS MCP, a Claude marketplace plugin that controls Palo Alto Networks PA-Series firewalls and Panorama with AI, opens the tool list on its marketplace page with these four names:

```
get_firewall_info
get_ha_status
get_active_sessions
get_system_resources
```

They are among the 117 tools that the listing says the plugin provides across 16 modules.